An academic who wants literature reviews automated, hypotheses generated faster, or a complex analysis run across multiple databases has a matching option in Claude. So does a research scientist aiming to scale work to emerging experimental platforms and platforms for AI-human collaboration. The fit for these needs is ToolUniverse, a scientific tools integration installed in the Claude Desktop App as a desktop extension.